**Q: My understanding is that once I archive an environment in the Claude API beta, nobody can start new sessions with it. True? And is that the same call as deleting?**

The first part is true: archived environments cannot be used to create new sessions. Archiving and deleting are separate operations with their own endpoints in the Claude API beta reference:

```
DELETE /v1/environments/{environment_id}
POST   /v1/environments/{environment_id}/archive
```

Delete Environment deletes an environment by ID and returns a confirmation of the deletion. Archive Environment archives an environment by ID, using POST on a path that ends in `/archive`. In both calls, `{environment_id}` names the environment that you are acting on.